**Customer support under Linked billing**

Linked billing (beta, part of Claude Platform OAuth) lets customers pay through their own Claude organization for the Claude usage in your product, and it leaves their support with you. You handle everything about your app, including the Claude usage that you bill to them. Anthropic gives these customers only the approval page and the Linked platforms page in their Claude Console. Tell your customers how to reach you, because all other questions about the app come to you.